Opening a `config.py` in Anthropic's agent-sdk-workshop and finding nothing but commented-out stubs and a blank system prompt is the intended state for one particular exercise. Most breakouts in the workshop arrive ready to go: someone has chosen the tools, written the prompt and provided mock data. The exception, where none of those choices has been made in advance and the file is left for the participant to complete, is the Freeform ("Build Your Own") breakout.